**I built a Claude Code skill that posts to Slack, and honestly I'm nervous Claude will fire it off whenever it feels like it. Can I stop that?**

Yes. Add one line to the skill's frontmatter, the YAML block at the top of `SKILL.md`:

```yaml
disable-model-invocation: true
```

With that set, Claude can't invoke the skill on its own, but you can still run it by typing its slash command. This field is meant for workflows that have side effects or whose timing you want to decide yourself. Typical cases are `/commit`, `/deploy` and `/send-slack-message`. The reasoning is the same for all of them: code that looks ready is not a reason for Claude to decide to deploy. Without the field, Claude Code lets Claude load the skill automatically when it seems relevant.